**Work that doesn't survive backgrounding in Claude Code**

A running monitor is an example of work that can't follow a Claude Code session into the background, and Claude's automatic replies to comments on an artifact also end if backgrounding goes ahead. In either situation, pressing `←` doesn't go straight to agent view (research preview). For work that can't move, Claude Code lists by name what it would stop and gives a separate count of tasks that carry over. The prompt shown in both cases is the `Background this session?` dialog.